An approval flow for tool permissions in Claude Managed Agents needs to know when the agent has stopped for input. The webhook (beta) that reports this, and that also covers waiting for a new user message, is `session.status_idled`; the event stream spells it `session.status_idle`. Async tool calls need different handling, because the session can remain `running` while one awaits a reply and the webhook might never be sent for it. Respond to them from the event stream as they come in.